`/v1/messages` used with `thinking` is the endpoint to which the data handling status of progress updates applies. That status is eligible for zero data retention, with restrictions that apply to Covered Models. Progress updates are the short notes that Claude writes between tool calls, shown in beta on select models when a Messages API request sets `thinking.display` to `"updates"`.